The connector process is running and the firewall is open, yet not one request from Claude has reached the dock-status tools at a city bike-share operator. The developer went the manual route and hasn't yet registered a certificate authority (CA) certificate.

With MCP tunnels on Claude Platform, a research preview on the Claude API for reaching private Model Context Protocol (MCP) servers, that step gates all traffic. Anthropic won't connect to a tunnel until it has a registered CA certificate. The rule exists because Cloudflare carries the transport, and it ensures payloads are encrypted every time they cross Cloudflare's network.

The developer registers the CA in the Claude Console and gives the proxy a server certificate signed by it. Programmatic access would have generated and registered the CA certificate automatically. Cloudflare can't read the payloads, although connection metadata still reaches it.